Priya, a backend developer at a logistics firm, has fixed how a request header is sent in the Anthropic SDK for Python. She wants a test that proves the fix without calling the live service, and she is unsure where to fake things.

The CLAUDE.md contributor guide in the `anthropics/anthropic-sdk-python` repository answers this: tests go through the public API. Priya calls the method a user would call, such as `client.messages.create`, and fakes only the HTTP layer, with `respx` or an `httpx2.MockTransport`. (The v1 line of the SDK is built on `httpx2`.) Her assertions check the wire request, meaning what the SDK actually sends, along with its headers.

The guide's reasoning is that tests built on `MagicMock` or private methods keep passing when the wire behaviour breaks, so the check belongs at the HTTP level.